**Worked example: valuing an acquisition with Claude and Databricks**

Consider a private equity firm that has added three Databricks servers to Claude as separate connectors. Genie turns plain English questions into SQL, the Functions server runs Unity Catalog (UC) functions that the firm wrote in Python or SQL, and AI Search (formerly Vector Search) searches indexed documents by meaning. An analyst sends this prompt:

> We're evaluating TechCorp acquisition (SaaS, $45M revenue, $12M EBITDA). What's a fair valuation and how much debt can we support? Include previous due diligence records in your analysis.

Claude might handle the request in four steps:

1. **Genie** queries market comparables for companies of similar size in the target's sector, which establishes valuation benchmarks.
2. **A UC function**, `estimate_debt_capacity()`, runs with the target's metrics to model leverage scenarios and stress-test covenant compliance. This function is one that the example firm defined for itself.
3. **AI Search** looks through the firm's due diligence index for relevant value creation playbooks and precedent transactions.
4. **Synthesis** combines these results into a valuation range, a recommended capital structure and relevant precedents.

The ideal reply is a report that gives the valuation range and a recommended offer price, with citations to the material that led to the recommendation.

This sequence is one possible workflow rather than a fixed one. Complex analyses like this may need multiple steps, so the analyst should ask Claude for a plan first and review the proposed approach.